Amara is adding live video sessions to a language-practice app. The credential her app produces asks for two times, when it was issued and when it runs out, and she is unsure what to put in either.

She is building an SDK JWT signature, the signed token used for Zoom Meeting SDK and Video SDK authentication. The authentication reference in the Zoom plugin for Claude, a partner-built plugin in Anthropic's knowledge-work-plugins repository, recommends a value for each:

- **Expiry (`exp`)**: set it about 10 seconds after generation.
- **Issued At (`iat`)**: set it 2 hours in the past, if `exp - iat >= 2 hours` is required.

The second recommendation is conditional. Where that gap is required, backdating `iat` by 2 hours satisfies it while `exp` still falls about 10 seconds after Amara generates the signature.